Obtaining access comes first and checking the result comes last. Between them, an organization adds its buckets and encryption keys as cloud resources, enables the feature for a workspace, and may choose to define a policy for workspaces created later. That five-part Claude Console sequence is how Enterprise Frontier Safeguards (EFS), a beta on Claude Platform, gets set up. Because certain choices along the way can't be undone, the plan should be settled before any of it begins.